Mei's monitoring script looks only for a top-level `error` key in replies from an MCP server. It never fires, even though some long-running jobs clearly die on rate limits.

She is looking at the wrong level. In the MCP Tasks Extension example from SEP-2663 (Final status, created 2026-04-27), a failed task arrives inside the JSON-RPC response's `result` object:

```json
{
  "jsonrpc": "2.0",
  "id": 4,
  "result": {
    "resultType": "task",
    "taskId": "786512e2-9e0d-44bd-8f29-789f820fe840",
    "status": "failed",
    "createdAt": "2025-11-25T10:30:00Z",
    "lastUpdatedAt": "2025-11-25T10:40:00Z",
    "ttlMs": 3600000,
    "statusMessage": "Tool execution failed: API rate limit exceeded",
    "error": {
      "code": -32603,
      "message": "API rate limit exceeded"
    }
  }
}
```

The JSON-RPC error from the underlying request is nested in the task, next to `status` and `statusMessage`. Mei changes her script to test whether `status` inside `result` is `"failed"` and then to read the nested `error`. The SEP preserves the design as accepted, and later changes appear in the current specification.